**Moving a vault credential request between platforms**

A developer porting a credential-creation request from `api.anthropic.com` to Claude Platform on AWS or to Google Cloud (Anthropic managed) changes three things: the address, the way the call authenticates, and how the workspace is given. The Claude API example names no workspace, the AWS one uses a header, and the Google Cloud one puts the ID in the path. The JSON body stays the same, as do `Content-Type: application/json`, `anthropic-version: 2026-10-21` and `anthropic-beta: managed-agents-2026-04-01`. In each case the operation is Create a Credential in the Managed Agents beta.